**Q: Where does `billing:attribution` come from? I don't see it spelled out in the app creation form.**

Look under **What the app can do** while you create the OAuth app in the Claude Console, and make sure **Bill and link to organizations** is selected. That option gives the app the `billing:attribution` scope, which lets it bill your customers with Linked billing, a beta on the Claude API. The next step is the checkbox **I accept Linked Billing Terms on behalf of** your organization, followed by **Continue**. The terms you accept there are the Linked Billing Beta Terms, and you accept them for the organization. You need the Admin role to do this.